"Make a page that shows this structure and lets me click each binding site" is the kind of request that Claude Science users can send to Claude when they want to explore results by clicking through them. The same approach works for molecules and tables as well as protein structures. Claude can be asked in this way for an interactive page with viewers, and for Team and Enterprise plans the **Artifacts** setting has to be on for interactive viewers.